Some tokens in a Claude Code `/context` breakdown are shown for awareness and don't count toward usage: tool schemas held out of the window, marked `deferred`. The other rows cover content occupying the context window (`used`), the window still remaining (`free`), and the reserve kept for compaction (`buffer`). A TypeScript Agent SDK application tells these four apart through the `kind` field on each `SDKContextUsageCategory` row.

```typescript
// usage is an SDKContextUsage
const deferred = usage.categories.filter((row) => row.kind === "deferred");
```